An outbound proxy may already be attaching the Google access token to calls headed for Claude Models on Google Cloud (Anthropic managed). In that case the SDK client can be told to omit the `Authorization` header. Drop any token provider or credentials object first, since those options don't combine with this one, and don't expect it in the `ant` CLI, which takes no setting to skip authentication. The setting is `skip_auth`, spelled `.skipAuth()` (Java), `SkipAuth` (Go), `skipAuth` (PHP and TypeScript), `.auth(Auth::None)` (Rust), or `GoogleCloudClientOptions.SkipAuth` (C#).